Customer emails reach a support lead at a subscription business in many forms: one person wants a typo in their name fixed, another wants their account wiped, a third wants their records in a file they can take elsewhere. She needs labels to route them to legal. The compliance-check skill in Anthropic's Legal Productivity Plugin lists eight types of data subject request (a request from a person about their own personal data): access (a copy of personal data), rectification (correction of inaccurate data), erasure or deletion ("right to be forgotten"), restriction of processing, data portability (structured, machine-readable format), objection to processing, opt-out of sale/sharing (CCPA/CPRA), and limiting use of sensitive personal information (CPRA). Her three emails map to rectification, erasure and portability. Identifying the type is the first step of the skill's intake.